A QA team runs an agent that clicks through a web store and files bug reports. To tighten up arguments, a developer wrote a loop that adds the same schema-enforcing flag to every entry in the request's `tools` list. Right after that change, the Claude API began rejecting the requests.

The flag is `strict: true`, which turns on strict tool use and makes Claude's tool inputs follow a tool's JSON Schema. Two toolset entries don't accept it: `computer_toolset_20260801` for computer use and `browser_toolset_20260801` for browser use. Setting `strict: true` on either one gets the request rejected.

The fix is to have the loop skip those two entries. The team's own tool definitions, such as a bug-filing tool with its `name`, `description` and `input_schema`, are where `strict: true` belongs.